`Authorization` headers supplied by Claude are stripped by Claude Tag from any request that matches a Bundle credential of type `bearer`, `basic`, `gcp_service_account_key` or `oauth2_jwt_bearer`. It makes no difference which header the credential uses for its secret; the removal happens in every such match. These four types are the ones managed through the Claude Tag API, which is in beta and available to Claude Enterprise organizations only.